**Q: Cohort classes on iOS with Zoom's Video SDK: what does the Zoom plugin's scenario cover?**

The partner-built Zoom plugin for Claude, hosted in Anthropic's knowledge-work-plugins repository, names this use case "training cohorts" on the iOS High-Level Scenarios page of its `video-sdk` skill. Two points describe it. One concerns running the class: session templates for cohort classes and facilitator controls. The other concerns the app's structure, worded as "Multi-scene layout handling with predictable lifecycle cleanup." Training cohorts is the last of the five iOS scenarios, following concierge mobile sessions, premium creator rooms, mobile field diagnostics and iOS-first support escalation.